**Do the guardrails go first or last when Anthropic's Claude support example assembles its prompt? I figured rules would lead.**

They go last. Anthropic's customer support agent guide orders the pieces as static content (fixed company and product information), then examples, then guardrails. In Python, the five constants are merged into one string with a space as the separator:

```python
TASK_SPECIFIC_INSTRUCTIONS = " ".join(
    [
        STATIC_GREETINGS_AND_GENERAL,
        STATIC_CAR_INSURANCE,
        STATIC_ELECTRIC_CAR_INSURANCE,
        EXAMPLES,
        ADDITIONAL_GUARDRAILS,
    ]
)
```

The first three entries hold the general Acme Insurance background, the car coverage details, and the electric car coverage details. `EXAMPLES` holds the sample customer interactions, and `ADDITIONAL_GUARDRAILS` holds the dos and don'ts. The resulting `TASK_SPECIFIC_INSTRUCTIONS` is the single string you use as the prompt.